A Message Batch, the unit of work submitted to Claude's Message Batches API (`POST /v1/messages/batches`), has two size limits. It can hold up to 100,000 requests or 256 MB. Each request in it is a Messages API request that will be processed asynchronously. A developer building a batch should track both the number of requests and the total size, because large requests can reach 256 MB well before the count reaches 100,000.